Ravi is a freelance producer who belongs to two organizations in Claude, his agency's and a client's. While the agency is selected, he installs the client's call-sheet tool as an app, and it can't get notifications or a menu bar item.

This is a limit of the beta for installing artifacts as apps. An app owned by another of a user's organizations can't get app permissions or full access until the user selects that organization and installs the app again. App permissions cover notifications, keyboard shortcuts, a menu bar or system tray item, and floating over other windows. Full access covers running programs and reading, changing, or deleting files without asking each time.

Ravi selects the client's organization in Claude and installs the call-sheet app again. App permissions allowed earlier can stay until the app's next version, so an older install may keep them for a while.